A neuroscientist writes to her Enterprise admin that she can't bring last year's projects from her old desktop research app into Claude. The work is still on her workstation, and the admin has two settings to check.

The first is **Allow members to add previous Claude Science app work** in **Organization settings > Claude Science**. If the admin sees it, it needs to be on so that members can add work from the standalone Claude Science app and keep working on it in Claude.

The second concerns custom roles. In **Organization settings > Roles**, if **Add previous Claude Science app work** appears, the admin turns it on in the custom roles that need it. The neuroscientist then adds her projects at claude.ai/move-claude-science.

One deadline applies: members of organizations with HIPAA compliance enabled can't add work after March 31, 2027.